Sending Claude a request field that the chosen model rejects produces a hard error. The beta Swift package Claude for Foundation Models, which connects Apple's Foundation Models framework to the Claude API, handles this by knowing in advance what each model takes and choosing request fields to match. That knowledge covers image input, structured output, adaptive thinking, effort levels, and sampling parameters. It lives in the capabilities declared on each `ClaudeModel` value, and a developer who picks one of the compiled-in constants gets the right set without declaring anything.